The Zoom Cobrowse SDK requires HTTPS. This JavaScript library, which lets a support agent see a customer's browser activity live, allows one exception: plain HTTP works on loopback or local development hosts, and nowhere else. The zoom-cobrowse-sdk skill in the partner-built Zoom plugin, part of Anthropic's knowledge-work-plugins repository, lists the rule under "HTTPS Required" in its overview of the SDK.